**We use the Entra broker for gateway sign-in. If the broker is missing or faulty on a machine, can Claude Desktop use the browser instead?**

It can, with the boolean `browserFallback` in the `inferenceGatewayOidc` object of Claude Desktop on 3P (third-party deployments). When `inferenceGatewayOidcAuthFlow` is `broker`, this setting continues sign-in in the system browser if the operating system's broker is absent or reports a fault.

Register the redirect URIs for both flows, and keep `resource` unset. Two consequences are worth knowing. After a fallback, the app stores any refresh token that the identity provider returns. A Conditional Access policy that checks the device can also refuse the browser sign-in, so the fallback may not succeed. Both keys are deprecated in favor of `inferenceIdpOidc` and `inferenceIdpAuthFlow` but keep working.